`commandId` is an option in the fifth argument of `SandboxManager.wrapWithSandbox` in the Anthropic Sandbox Runtime. It sets the attribution key under which a command's violations are stored. The README recommends an opaque per-invocation value, such as a tool-use id. Keys compare on only their first 100 characters, so without it long commands with a shared prefix cross-attribute, and a rerun of identical text inherits the earlier run's events. Pass the same non-empty string to `annotateStderrWithSandboxFailures` or `getViolationsForCommand`. An empty `commandId` counts as none, leaving the command as the key.

```typescript
const wrapped = await SandboxManager.wrapWithSandbox(
  command,
  undefined,
  undefined,
  undefined,
  { commandId },
)
```